**Two phases in my workflow show up with identical labels, though I told the agent to put a distinguishing suffix at the end. Did it ignore me?**

Check the length first. The Claude Managed Agents (beta) server cuts dynamic workflow run names and phase names to 64 characters, and their descriptions to 256 characters. If both labels are exactly 64 characters long, truncation is the likely explanation for the missing suffix. These lengths are server-set and not configurable.

A practical fix is to tell the agent in its `system` prompt to keep run and phase names within 64 characters and to move longer detail into the description, which has room for 256.